**Recording period depreciation with Anthropic's finance plugin**

To record depreciation for a period, Anthropic's finance plugin credits accumulated depreciation and debits depreciation expense, split by department or cost center. The amount comes from the fixed asset register or depreciation schedule and is worked out per asset class and method (straight-line, declining balance or units of production). In the plugin's `journal-entry` skill, this is the `fixed-assets` type, which covers intangibles and their amortization as well as fixed assets.